After changing one setting to switch off Claude's generated content, Kwame, an administrator at a software consultancy, is surprised that Claude still saves interactive pages on employees' machines. He had set `artifactsEnabled` to `false` in Claude Desktop on third-party (3P).

That key has a narrower reach than its name suggests: it controls only Design and Slides artifacts, meaning designs and slide decks. The interactive pages are live artifacts, and they have separate keys, such as `liveArtifactsEnabled`, which apply whatever value `artifactsEnabled` has, in Code sessions too. Setting `liveArtifactsEnabled` to `false` turns them off.

Kwame's change can also affect his developers. In Claude Desktop 20.3155.0 or later, `artifactsEnabled`, `artifactsDesignEnabled` and `artifactsSlidesEnabled` also decide whether users have Design and Slides in Code sessions.